**Uploads that fit one model and overflow another**

A contract-drafting tool lets its users pick from several Claude models, and the developer has hard-coded one input size limit for all of them. She wants the upload form to warn people according to the model they actually picked, and to hide options that the model can't use.

The Claude Models API supplies this information programmatically. For every available model, it returns three things that matter here: `max_input_tokens`, `max_tokens`, and a `capabilities` object. Her backend can query the Models API, find the entry for the selected model, and drive the size warning from `max_input_tokens`. It can consult `max_tokens` when it sets the output limit, and read `capabilities` to decide which options to display. The constant in her code is replaced by values that the platform reports for each model.